**We followed Anthropic's cookbook on reducing Claude API spend, and now our product team wants faster responses too. Can we use the same playbook for speed?**

No, because tuning for latency involves a different set of tradeoffs than tuning for cost. The Claude Cookbook guide "Cost Optimization on the Claude API," published August 9, 2026, does not cover latency optimization, and it said that a follow-up cookbook was planned for that topic. Some of the cost guide's techniques work against response speed: the Batch API, `tool_search` deferral (finding tool schemas through a search step instead of loading them up front), and code execution round-trips all accept added latency in exchange for lower cost. Treat faster responses as a separate tuning exercise from lowering dollars per task.